**Change description: move the docs agent to a flags-only `ant` command**

This change replaces the YAML heredoc in our setup script with flags. The script uses Anthropic's `ant` CLI to create a beta Managed Agents agent on `claude-opus-5-6`.

```sh
AGENT_ID=$(ant beta:agents create \
  --name "Research Agent" \
  --model '{id: claude-opus-5-6}' \
  --tool '{type: agent_toolset_20260401, default_config: {permission_policy: {type: auto}}, configs: [{name: web_fetch, enabled: true}, {name: web_search, enabled: true}]}' \
  --tool '{type: custom, name: search_docs, description: Search the docs, input_schema: {type: object, properties: {query: {type: string}}}}' \
  --transform id -r)
```

*Motivation.* The old version listed the toolset in the heredoc and added `search_docs` with one `--tool`. That flag replaced the body's `tools` array outright, so the toolset was lost. Arrays build up only across repeated flags (`--tool`, `--event`, `--message`), one element per flag, so both tools are now flags.

*Syntax.* `--name` is a scalar field and maps straight to a flag. The `--model` and `--tool` values use relaxed YAML with unquoted keys; strict JSON would be accepted too.

*Toolset settings.* `permission_policy: {type: auto}` under `default_config` is the default policy, and each entry in `configs` adjusts one named tool. Web fetch and web search stay on because this agent does research on the web. Copies of the command for agents without that need should set both to false.

*Output.* Later steps need the new agent's ID. `--transform id` selects it from the response, and `-r` (`--raw-output`) drops the quotes, jq-style, so `$AGENT_ID` holds the bare value.